`aws bedrock put-trusted-access-program-account-enrollment` with `--opt-in disabled` turns a program off for an AWS account. An Enterprise Frontier Safeguards (EFS) platform on Amazon Bedrock runs this AWS CLI command twice: for `anthropic-efs` (EFS) and for `anthropic-edc` (Enterprise Data Controls). The account then doesn't inherit either program if its AWS Organization enrolls.

```bash
aws bedrock put-trusted-access-program-account-enrollment \
  --program-identifier anthropic-efs \
  --opt-in disabled \
  --region us-east-1

aws bedrock put-trusted-access-program-account-enrollment \
  --program-identifier anthropic-edc \
  --opt-in disabled \
  --region us-east-1
```